**Message: `Nothing started. A custom /ship isn't loaded`**

`Nothing started. A custom /ship isn't loaded` is a Claude Code message that you can see when a custom skill or command uses a name reserved by the built-in commands. The same message exists for `/steward`. What you do next depends on which command you wanted. Typing the same line again runs the built-in one. To run your custom one, rename it, then restart Claude Code.